A furniture retailer's chat assistant reads the same product catalog from the prompt cache all day, so rereading stored text is a big share of its usage. The developer is choosing among Claude Sonnet 5.6, Claude Sonnet 5.5 and Claude Sonnet 5 and wants to know where the Claude API prices differ.

Four rates match across the three models, in USD per million tokens (MTok): $2 base input, $2.50 for 5-minute cache writes, $4 for 1-hour cache writes and $10 output. The difference is the cache hit, the charge for reading a prompt prefix from the cache. It is $0.10 / MTok on Sonnet 5.6 and Sonnet 5.5, and $0.20 / MTok on Sonnet 5. Reading 100 million catalog tokens from the cache costs $10 on either newer model and $20 on Sonnet 5.